Neither elapsed time nor the end of the real work closes a deferred custom tool call on the Messages API, which measures no timeout and looks only at the conversation. With async tools (Claude Opus 4.8 and newer models), a build may have completed on the application's server ten minutes ago, yet nothing changes until `messages` contains a `tool_result` for that call that lacks `status: "running"`. That block is the final result. For as long as it's missing, the async call counts as running.